**Do slow tools with late results change my security picture on the Claude Messages API?**

*I'm moving our build tool to async tools with `claude-opus-5-6`. Is this only a scheduling change, or is there a security angle?*

There is a security angle. Async tools, which need no beta header of their own, let your application answer a slow call right away with a `tool_result` block whose `status` is `"running"`, then send a second `tool_result` for the same call when the work finishes. The real result can therefore appear much later in the conversation than its call. That distance raises the chance that someone can use prompt injection, meaning planted text that tries to steer Claude, to make fake text look like the tool's result. Enforce risky steps in your own code.